**Getting the full error when Remote Control can't obtain its credential**

Searching a debug log for `code-session` reveals why Claude Code could not get the short-lived Anthropic API credential that sets up Remote Control, the link between a local session and your phone or browser. Produce the log by launching from the shell like this:

```bash
claude --remote-control --debug-file claude-debug.log
```

Use this procedure when Claude Code reports "Remote credentials fetch failed".